The **Organization ID for the key policy** appears in the dialog where you add a customer-managed encryption key (CMEK), on Claude Platform and Claude Enterprise alike. Compare it with your AWS KMS key policy and make sure the policy contains it before you paste the key ARN and click **Add**. In the policy, the ID belongs in this condition, in place of the placeholder:

```json
"Condition": {
  "StringEquals": {
    "kms:EncryptionContext:anthropic:org_uuid": ["<ORGANIZATION_UUID>"]
  }
}
```